Before picking a language, a team building an appliance-repair assistant lists one requirement. Service manuals come back from their search function as very long text, and they want to adjust that output, or mark it for caching, before Claude reads it.

The tool runner, a beta SDK helper that automates the tool-calling loop, allows tool results to be modified before they are sent back. Two typical uses are transforming the output and adding metadata such as `cache_control`, which enables prompt caching on a tool result.

How much can be edited depends on the SDK:

- Python and TypeScript can change the `tool_result` block itself, fetched with `runner.generate_tool_call_response()` or `runner.generateToolResponse()`.
- C# builds the block internally and has no hook to alter it.
- Go has no hook for the outer block either, though a handler can set `cache_control` on the inner content blocks it returns.